An operations engineer is tired of two things: checking a dashboard to see whether builds passed, and chasing his lead for sign-off on changes. He wonders whether both could happen in the Zoom chat that his team already keeps open.

Both appear among the common use cases in the Zoom plugin's `build-zoom-team-chat-app` skill. For notifications in Zoom Team Chat, it lists CI/CD build notifications, server monitoring alerts, scheduled reports and system health checks. For workflows, it lists approval requests, task assignment, status updates and form submissions.

His build results are a notification, and his sign-offs are an approval workflow. The skill sketches the approval pattern like this:

```
Request → Send card with buttons → User clicks → Update status → Notify
```

Button handling is filed under the skill's interactive features for the Chatbot API, the integration type that sends messages under a bot identity.